**Why does Claude use a key called `openai/ui` for entry points?**

*My MCP tool already declares `openai/ui` for another host. Funny to see Claude using the same name. Will the tool just work as is?*

The key originates in the OpenAI MCP extensions, and Claude reads it to find global entry points, the marks that let it list an MCP App on the Artifacts page. Having the key isn't sufficient, though. Claude also needs `ui.resourceUri` in the tool's `_meta`, so confirm that both are present:

```json
"_meta": {
  "ui": { "resourceUri": "ui://example/home" },
  "openai/ui": { "entrypoints": [{ "type": "global" }] }
}
```

If `ui.resourceUri` is missing from a tool that you set up for a different host, add it.